**Q: Which `tool_choice` types work on Claude Mythos 5.1 and Fable 5.1?**

At their September 1, 2026 launch, both models behaved the same way:

| `tool_choice` type | Result |
|---|---|
| `auto` | Unchanged |
| `none` | Unchanged |
| `any` | 400 error |
| `tool` | 400 error |

`any` and `tool` aren't supported on Claude Fable 5.1 or Claude Mythos 5.1, so code carried over from another model fails if it sets either type. When the goal behind that setting was tool inputs that are guaranteed to conform to your schema, use strict tool use or structured outputs on these models.